`active`, `pending` and `rejected` tell a platform what to do next with an end customer's user profile. The first clears the platform to send requests, the second calls for another check later, and the third means the customer can't use Enterprise Frontier Safeguards (EFS). On Claude Models on Google Cloud (Google managed), where EFS is in beta, these values appear on the retrieved profile, as in this Python call. The field that holds them is `programs.efs.status` (in C# and Go, `Programs.Efs.Status`).

```python
client = anthropic.Anthropic()
profile_id = "uprof_011CZkZCu8hGbp5mYRQgUmz9"

profile = client.user_profiles.retrieve(profile_id)
print(profile.programs)
```